**`BetaManagedAgentsEventParamsOfUserInterrupt` is undefined in Go SDK v2. What's the replacement?**

No constructor replaces it. For Claude API version 2026-10-21, Go SDK v2 turns required one-value type fields into constants. Four beta union constructors took the type and nothing else, so they were removed:

* `BetaManagedAgentsEventParamsOfUserInterrupt`
* `BetaManagedAgentsMultiagentRosterEntryParamsOfBetaManagedAgentsMultiagentSelfs`
* `BetaManagedAgentsCredentialNetworkingParamsOfUnrestricted`
* `BetaOutputBehaviorParamOfCreateNew`

Build the union directly, and set the variant's field to a pointer to the empty struct. For the Managed Agents user interrupt event, that looks like this:

```go
anthropic.BetaManagedAgentsEventParamsUnion{
	OfUserInterrupt: &anthropic.BetaManagedAgentsUserInterruptEventParams{},
}
```

Leave the `Type` field out, because it marshals as its one value. The other three follow the same pattern, each with its own union field and struct.